The plugin-dev hook-development skill sets out best practices for Claude Code hooks as seven dos and six don'ts. Do use prompt-based (LLM-driven) hooks for complex logic, use `${CLAUDE_PLUGIN_ROOT}` (the plugin directory) for portability, validate all inputs in command (bash) hooks, quote all bash variables, set appropriate timeouts, return structured JSON output, and test hooks thoroughly. Don't use hardcoded paths, trust user input without validation, create long-running hooks, rely on hook execution order, modify global state unpredictably, or log sensitive information.